**Explaining why a bill was reduced**

During month-end close, a bookkeeper notices that a client's total in Sequence is lower than the amount originally billed. He thinks part of the charge was credited back, and he wants to see the reduction next to the bill that it changed.

A credit note is a document that reduces what a customer owes, and reviewing credit notes is a key feature of the Sequence connector for Claude. The connector can check credit notes and adjustments alongside their related invoices, so the bookkeeper can look at both together. Its two credit note tools are `getCreditNote` and `listCreditNotes`.

He can put the request to Claude in plain language, for example by asking for that client's credit notes and adjustments together with the invoices they relate to.